Detectors D1, D11 and D2 of the fraud-detection skill in Anthropic's anthropics/healthcare repository check claims against NCCI edits that CMS releases each quarter as zip files. D1 and D11 rely on Medically Unlikely Edits, stored as `mue` and `mue_medicaid`; the Medicare file follows the pattern `cms.gov/files/zip/medicare-ncci-{q}-practitioner-services-mue-table.zip`. D2 relies on Procedure-to-Procedure edits, whose filename comes in four parts (f1–f4) and contains a `v###` version that has to be probed again each quarter. Those edits are stored as `ptp` and `ptp_medicaid`.